`cma-onprem`, the name used in self-hosted Claude Managed Agents 0.15.0 and earlier, becomes `cma-server` in the releases that follow. The rename applies to the names of commands and SDK helper packages. If you upgrade from 0.15.0 or an earlier release, update every script, import, and alert that names a command or one of those packages so that it uses `cma-server`.